**Design note: supporting long Claude Code tasks across a team**

**Scope.** Claude Code has two ways to keep a task going while an engineer is away. Remote Control steers a session that stays on the engineer's machine. A cloud session runs the task in a cloud VM. This note lists what each needs from the organization.

**Eligibility.**

| | Remote Control | Cloud session |
|---|---|---|
| Pro, Max, Ultra | Available | Available |
| Team | Available after an Owner enables it | Available |
| Enterprise | Available after an Owner enables it | Premium seats or Chat + Claude Code seats |

The Owner's step is the Remote Control toggle in Claude Code admin settings. Remote Control doesn't support API keys, so an engineer who relies on one can't use it that way.

**Where cloud sessions are the better fit.** They suit an engineer whose computer must close or shut down before the task ends. They also suit running multiple tasks in parallel, starting with no local setup, and working on a repository that the engineer hasn't cloned.

**Dependency: GitHub.** Cloud sessions need it in two places: repository cloning in Anthropic-hosted environments, and pull request creation.

**Limit: inactivity.** Surviving a closed laptop doesn't mean a cloud session lasts indefinitely. After a period of inactivity it stops and the VM is reclaimed. An engineer who reopens it gets the conversation history back, while any background work still running at the stop, such as a long test run, is lost. Engineers shouldn't count on a background job outlasting its session.